**I need one slide justifying the engineering time for prompt caching. Any measured number at stock settings?**

About threefold, on coding work. Anthropic re-priced the recorded token counts from its runs on a 478-problem subset of the SWE-bench Pro coding benchmark, comparing an uncached bill with the bill as a customer's organization is metered. At default effort levels, going without prompt caching would cost:

- 3.3 times as much on Claude Opus 5.5, whose default is `medium`.
- 3.1 times as much on Claude Sonnet 5.5, whose default is `high`, with cache reads at $0.10 USD per million tokens.

Label the slide with the effort level and the cache-read price, since the factor changes with both. These numbers describe that benchmark subset, and your own workload may differ.